A leaf in the Access Transparency transparency log (beta, Claude Platform) is a deterministic serialization of an Access Transparency event's documented fields. Leaves are written in a set order relative to the Compliance API's Activity Feed. When an event becomes eligible to appear on the feed, Anthropic first appends it to the organization's log as a leaf, and only then serves it on the feed.